**Q: I have a napkin sketch of an app screen. Can Claude make it clickable, and where would I go to do that?**

Claude Design does this. Give it your sketch, a screenshot or a plain-language description, and Claude produces an interactive prototype of the interface in the form of an artifact. From there you can edit the artifact directly, share it with your team, or pass it to Claude Code, the agentic coding tool, to build. You have three places to start: inside any conversation with Claude, in the Artifacts tab, or in the dedicated space at claude.ai/design.